**Q: My gut says the 1-hour prompt cache on the Claude API only pays off once half my turns come after an idle gap. Close?**

Far too high. On Anthropic's 20-issue triage job, the 5-minute and 1-hour settings broke even when roughly 3% of turns followed a pause. The median break-even share was about 3.3% on Claude Sonnet 5, 3.1% to 3.2% on Claude Opus 5.5 (at both `medium` and `high` effort), and about 3.1% on Claude Sonnet 5.5.

Each figure is a median across sessions, and each session's break-even share was computed from its own turn-by-turn context sizes. The numbers therefore describe that job. Count the gaps between your own requests before picking a duration.